**How do I see what a role in my Claude Enterprise org is allowed to do, via the API?**

Call the List RBAC Role Permissions endpoint of the Claude API. RBAC stands for role-based access control, and this endpoint returns the permissions that one RBAC Role grants. It is a GET request, and the role's ID goes in the URL path:

```
GET https://api.anthropic.com/v1/organizations/rbac_roles/$RBAC_ROLE_ID/permissions
```

Replace `$RBAC_ROLE_ID` with the ID of the role you want to inspect. If no role has that ID, the API answers with HTTP 404 and the error code `rbac_role_not_found`. Only Claude Enterprise organizations can use the RBAC Roles API.